"Data plane," in the recommended setup for Claude Managed Agents (beta), means running sessions with a stored agent ID, and application code owns it. Its counterpart, the control plane, consists of create and update operations and is best left to Anthropic's `ant` CLI. A Java app that must provision programmatically can call `client.beta().agents().create` itself. In production that call belongs in setup code and stays out of the request path.